A ferry terminal's voice kiosk reads answers aloud, and they run too long for travelers with a boat to catch. The developer turned the model's thinking setting down. Turns finished sooner and the kiosk looked up the timetable less often, but the spoken answers were about as long as before.

That fits how effort works on Claude Fable 5.2. The level sets how much the model thinks, how many tool calls it makes, how long a turn takes, and how many tokens it uses, which is why it should be tuned alongside the prompt. It has little effect on the length of responses. Length and tone are changed by prompting, for example with a system prompt line asking for one or two friendly sentences. Add that line for new conversations only, since changing `system` on a resumed Claude Fable 5.2 conversation can return a 400 error.